**Would it save time to bake the environment secret into my Claude Code runner VM image?**

Keep it out. The secret that a Claude Code self-hosted runner starts with is placed at each VM's first boot. For a runner that goes through the self-hosted Agent Proxy (public beta), first boot has three steps, in order:

1. Add the hosts entry for the proxy.
2. Place the runner's secret.
3. Start the runner's systemd unit.

One more thing must stay out of the image: `/var/lib/claude-runner-started`. The example unit creates that directory with `mkdir` before the runner starts, and the start fails at that line when the directory already exists.